Gaps in what a customer stated stay visible on a quote made with the claude-for-manufacturing plugin. An unstated commercial term, recorded as null, is priced to the plant's own standard, with that assumption written on the exclusions list. A line that has a drawing but a null `revision` may be quoted only if the assumptions name the revision as unknown. In both cases the form's row in `missing_register` is retained. These are the intake form contract's rules for the `quote-build` skill.